A telehealth scheduling company already pulls Compliance API Activity Feed events into its security dashboard. Now an engineer wants cryptographic proof that Anthropic's access records were not edited later, and she searches for a new permission to request.

She already has what she needs. The Access Transparency transparency log, a beta append-only signed record available to eligible customers, is read with a Compliance Access Key carrying the `read:compliance_activities` scope. That is the same key and scope that the Activity Feed uses, and no separate log permission exists.

This also determines who can see the log's contents. Any key able to read an organization's Activity Feed, whether issued for that organization or for its parent, can read the whole log. That includes the event fields inside entry bundles, which hold the log's raw entries.